**`GET /pages/{id}` in the Notion API**

`GET /pages/{id}` returns a Notion page's metadata and its properties. It does not return the page body, and the notion-api skill's reference in the anthropics/claude-tag-plugins repository says to use block children for that content. The endpoint accepts a `filter_properties` query parameter, which is repeated to select a subset of the page's properties instead of all of them.